New to MCP here. Someone gave me an MCP server and said Claude can use its tools straight from an API request. What does that look like in Java?

The feature is the MCP connector (MCP is the Model Context Protocol), and in the Anthropic Java SDK it is beta, so the request goes through `client.beta().messages()`. The request builder needs two calls that work as a pair. One declares the server, and the other adds a toolset that refers to the server by name:

```java
.addMcpServer(...)
.addTool(BetaMcpToolset.builder().mcpServerName(...).build())
```

Fill in your server's details in `.addMcpServer(...)` and its name in `.mcpServerName(...)`. `BetaMcpToolset` is in `com.anthropic.models.beta.messages`, and so is the `MessageCreateParams` you should build on, since the non-beta package has a class with that same name.